Connecting straight to the server from inside the office network, Kwame can see the review of flagged agent sessions. Through the public address of his moving company's console, the same feature is gone. Two proxies sit on that public path in front of the self-hosted Managed Agents server that runs the firm's quote-estimating agents.

What he sees on the direct route is risk detection, which reviews sessions and flags high-risk ones, and a proxy can hide it from the console. The path to check is `/cma-server/console/features`. Every proxy has to pass that path, and it has to pass the caller's `Authorization` header with it. Correcting only one of Kwame's two proxies is not enough: he should confirm both the path and the header on each of them.